The Trellis plugin for Claude includes tools for judges, experts, parties and attorneys in its Search group, whose names start with `Search-`. Judges have two tools, `Search-search_judges` and `Search-get_judge_profile`. Experts, parties and attorneys are covered by `Search-search_experts`, `Search-search_parties` and `Search-search_attorneys`. The Claude marketplace listing for Trellis also places `Search-get_specialties` and `Search-get_matter_types` in this group.